`"tools": {"listChanged": true}` is a server capability in the Model Context Protocol (MCP), version `2026-07-28`, returned in the `capabilities` object of `server/discover`. It says two things. The server supports the tools primitive, meaning executable functions that AI applications can invoke, and it can honor a `toolsListChanged` filter in `subscriptions/listen`, the long-lived stream for change notifications. Clients that request this filter receive `notifications/tools/list_changed` when the tool list changes.